**`dreams.create`, `dreams.cancel` and `dreams.archive`**

`dreams.create`, `dreams.cancel` and `dreams.archive` are the write permissions for Dreams on Claude Models on Google Cloud (Anthropic managed). They authorize `POST /v1/dreams`, `POST /v1/dreams/{dream_id}/cancel` and `POST /v1/dreams/{dream_id}/archive` respectively, and they belong to `roles/claude.user` and `roles/claude.admin`. `roles/claude.viewer` is restricted to the two read permissions, `dreams.get` and `dreams.list`. Because Dreams is in research preview, access to the feature has to be requested.